**Worked example: sending one package with the EasyPost plugin in Claude**

Suppose a shop owner has connected an EasyPost account through the EasyPost plugin from the Claude marketplace and wants to send a parcel. The steps below follow requests that the plugin's listing supports. The tool names are matched to each step by what the names suggest, since the listing gives the names without descriptions.

1. **Start with the address.** The plugin's address tools are `create_and_verify_address` and `get_address`.
2. **Ask for rates.** Getting shipping rates is one of the listed requests, and so is confirming live carriers. The tools named for setting up and retrieving a shipment are `create_shipment` and `get_shipment`.
3. **Buy the label.** This step costs money, because a label purchase charges the payment method on the owner's EasyPost account. The listing says that Claude displays the carrier, service, and price and asks for confirmation before going ahead. The tool named for buying a shipment is `buy_shipment`.
4. **Arrange a pickup if one is wanted.** Three tools carry pickup in their names: `create_pickup`, `buy_pickup`, and `cancel_pickup`.
5. **Follow the parcel.** The owner can ask Claude for the delivery status. The tracking tools are `create_tracker` and `get_tracker`.

The owner could also ask Claude to add insurance coverage or, later, to check a claim. Adding insurance is charged in the same way as a label, and the listing describes the same confirmation step for it.